Three claims from a decoded Microsoft Entra token get copied into Anthropic's configuration when an Azure managed identity federates with the Claude API. The `aud` value, which in a v2.0 token is the client ID GUID (`<APP_ID>`) of the app registration representing the Claude API audience, must be copied exactly. The `oid` value names the managed identity by object ID, and `tid` names your tenant. In the federation rule, the first goes in `match.audience` and the other two go in `match.claims`.